The iteration workflow in the skill-creator skill, published in Anthropic's anthropics/financial-services GitHub repository, has four steps for improving a Claude skill:

1. Use the skill on real tasks.
2. Notice struggles or inefficiencies.
3. Identify how SKILL.md or bundled resources should be updated.
4. Implement changes and test again.

SKILL.md is the skill's required file of metadata and instructions. Bundled resources are its optional scripts, references and assets.